**`/v1/messages` round trips when the advisor tool is on**

The advisor tool (beta) lets an executor model get guidance from a higher-intelligence advisor model without adding round trips for your application. The call, the advisor's inference pass and the executor's continuation all take place within one `/v1/messages` request, which yields one response. A single exception exists: if a turn pauses mid-call, your application sends a follow-up request to resume it.